**Briefing: Block's Bradley Axen on Claude Fable 5 (October 8, 2026)**

*The piece.* "How Block orchestrates Claude Fable across thousands of pull requests" is an interview that Anthropic published in its Perspectives category on October 8, 2026. The speaker is Bradley Axen, Head of AI Capabilities at Block. He covered three subjects: the change that frontier models such as Claude Opus 5 and Claude Fable 5 brought to engineering at Block, the agent orchestration patterns that Block applies with Fable, and the part safeguards play when every employee can reach frontier models.

*The company.* Block makes tools that help businesses and individuals participate in the economy. Square serves sellers, and Cash App serves consumers. Axen's team builds end-to-end AI products and also works with the Square and Cash App teams on AI features for customers.

*Who gets the models.* According to Axen, anyone at Block in a technical role had full access to the most frontier models, because always working at the edge of what's possible is a big part of the company's strategy. That access came with an efficiency problem. Axen called using Fable to fix a typo in a README "a very bad use of resources," and said Block had been building an auto-selector, a tool that helps employees decide which model to use and when.

*What comes next.* Axen described the next phase as bringing AI to customers through Block's own products. His examples were a small business that wants help with back-of-house operations and a Cash App customer managing their finances. He also offered a prediction: "Increasingly, I think our products will be built on demand with AI to solve specific problems."